**Four ways to decide where a document is cut**

A developer preparing documents for RAG (Retrieval Augmented Generation) with the Claude API has to decide where each piece begins and ends. Cutting at a fixed length is called size-based chunking. Cutting along headers, paragraphs and sections is structure-based chunking. Keeping related consecutive sentences together is semantic-based chunking. Those are the three main approaches. Grouping a set number of sentences per piece is a further option, a practical middle ground known as sentence-based chunking.